Web fetch controls for a whole organization reached the Claude Console on October 20, 2026, on the Capabilities page. An organization admin could switch web fetch off there, or leave it on and set allowed or blocked domains. Switching it off had two different effects. A Messages API request that included the web fetch tool failed with a 400 error. In a Claude Managed Agents session, `web_fetch` calls instead returned an error result to the agent.